Claude for PowerPoint supports a common workflow for closing a gap in a deck's argument. The user notices that something is missing, describes it in Claude's built-in chat inside PowerPoint, and Claude fills it in. This replaces the manual route of switching to a browser to draft the text and then formatting a new slide by hand.